**`GetAlphaBuffer` and `GetAlphaBufferLen` on `YUVRawDataI420`**

`GetAlphaBuffer()` and `GetAlphaBufferLen()` return the alpha mask of a raw video frame and its length in the Zoom Windows Meeting SDK. The mask, used to remove participant backgrounds, exists only while alpha channel mode is enabled. For that reason the Zoom plugin's raw capture guide tests for a non-null buffer and a length greater than 0 in `onRawDataFrameReceived`, and otherwise processes the frame normally.

```cpp
void onRawDataFrameReceived(YUVRawDataI420* data) override {
    char* alphaBuffer = data->GetAlphaBuffer();
    unsigned int alphaLen = data->GetAlphaBufferLen();
    
    if (alphaBuffer != nullptr && alphaLen > 0) {
        ProcessWithAlphaMask(data, alphaBuffer, alphaLen);
    } else {
        ProcessNormalFrame(data);
    }
}
```